**How `map_query_to_reference` prepares and fine-tunes the query**

`map_query_to_reference`, the pipeline function in the scArches (single-cell architecture surgery) guide of the scvi-tools skill in Anthropic's bio-research plugin, works on a copy of the query. It subsets that copy to the reference's genes, stores counts in a layer, maps it and fine-tunes with zero weight decay. `ModelClass` is `scvi.model.SCANVI` when `model_type` is "scanvi" and `scvi.model.SCVI` otherwise.

```python
adata_query = adata_query.copy()
adata_query = adata_query[:, reference_model.adata.var_names].copy()
adata_query.layers["counts"] = adata_query.X.copy()

ModelClass.prepare_query_anndata(adata_query, reference_model)
query_model = ModelClass.load_query_data(adata_query, reference_model)

query_model.train(
    max_epochs=max_epochs,
    plan_kwargs={"weight_decay": 0.0}
)
```